**Avoiding duplicate Claude Tag Bundles after a failed request**

When a request to make a Claude Tag Bundle times out or returns a 5xx error, an immediate retry risks a duplicate. A `display_name` does not have to be unique among Bundles, so a repeated request makes another Bundle under the same name. The recommended sequence is a brief wait, then a listing of the organization's Bundles, and only after that a new attempt. This advice applies to Create Bundle in Anthropic's beta API, `POST /v1/organizations/claude_tag/bundles`.